**The Plugins page on Claude Enterprise plans**

The Plugins page is a single page in Claude that holds everything a member adds to Claude. Anthropic announced in the Claude changelog on December 7, 2026 that it is now available on Enterprise plans. On that page, a member's own plugins are listed first.